**I'm new to Claude Code and sometimes see errors scroll by while Claude is working with its tools. Am I supposed to step in each time?**

Usually not. Tool errors in Claude Code come from Claude's own tool calls, meaning the requests Claude makes to use a tool during a turn. Claude corrects most of these errors on its own, with no change from you. A one-off `No such tool available` error is a typical case: Claude reads the error as the call's result and carries on with the turn.

Some tool errors do need you. If an HTTP MCP server's connection closes before a call is answered, for example, you should check whether the action already happened before the tool runs again.